**Seeing Why a Ticket Went to a Given Team**

To make each routing decision visible, three items appear in the console before a ticket's answer: the list of teams on offer, the classifying LLM's explanation under the heading "Routing Analysis:", and the team it chose. The specialist's reply is handed back to the caller, which prints it separately. The function doing this is `route()`, from the sample Python routing workflow in the Claude Cookbook's "Basic workflows" notebook of December 19, 2024. Here `support_routes` maps team names to specialist prompts.

```python
response = route(ticket, support_routes)
print(response)
```

The account-access ticket produced these lines, with the reasoning omitted:

```
Available routes: ['billing', 'technical', 'account', 'product']
Routing Analysis:
...
Selected route: account
```